**Postmortem: our KMS was timing out for a while and Anthropic's key events never fired. Bug?**

It's a known gap. With organization webhooks (beta, Claude API), `external_key.failed` and `external_key.recovered` start from a real refusal of a customer-managed encryption key. An outage or timeout at your key management service (KMS) isn't a refusal, so you might miss both events.

A second case is worth adding to your notes. When keys at several organizations start failing at about the same time, you might miss both events and the notification emails too, because the cause might be Anthropic or a cloud provider.

Cover these cases by alerting on the Messages API errors `cmek_key_disabled`, `cmek_key_network_blocked` and `cmek_key_unreachable`.